# Rollout plan: Claude for Microsoft 365 through Microsoft Foundry

This sample plan stages a deployment of the Claude add-ins for Excel, PowerPoint, Word, and Outlook. The setup wizard has produced two manifest files, `manifest.xml` and `manifest-outlook.xml`. The same stages suit Amazon Bedrock, Google Cloud Vertex AI, or an LLM gateway.

**Stage 1: local validation.** Custom manifest deployment is the most common place for trouble, so test before touching the tenant. Run `/claude-for-msft-365-install:debug` to sideload and validate a manifest locally.

**Stage 2: upload.** The path in the Microsoft 365 Admin Center is Settings, then Integrated apps, then Upload custom apps. With the app type set to "Office Add-in", upload `manifest.xml`. Repeat for `manifest-outlook.xml`, which goes in as its own custom app.

**Stage 3: pilot.** When asked who gets the add-in, pick a pilot group, then accept permissions and finish deployment. The pilot's purpose is to confirm that the add-in functions. If it never appears, if sign-in fails, or if users still see old configuration after an update, run `/claude-for-msft-365-install:debug` again to diagnose the cause.

**Stage 4: wider assignment.** Extend the assignment once the pilot succeeds. You can edit it at any later point without deploying again. One extra step applies when the enterprise application requires assignment: the added users must also be assigned in that application.

**Management option.** An organization that manages Claude Desktop from the Enterprise Admin Console is able to manage Claude for Microsoft 365 in that console as well. That route has its own requirements and its own steps for admins and members.